# Worked Example: Which Registry Goals Does a Contribution Serve?

The Registry Working Group runs the official MCP Registry, an open catalog and API that lists publicly available Model Context Protocol (MCP) servers. Its initial charter was dated 2026-04-08. Two of the charter's success criteria concern adoption, one for metadata coming into the registry and one for metadata going out. Three cases show how they apply.

**Case 1: a maintainer publishes a widely used public server.** This counts toward the supply-side criterion, which is met when most popular, publicly available MCP servers are published to the registry. The group supports it through documentation, onboarding guides and outreach meant to drive catalog coverage. What the maintainer publishes is metadata, because the registry does not host, distribute or execute server code or binaries.

**Case 2: a team builds a directory that reads from the official registry API.** A service that further distributes server metadata is a sub-registry. The work serves the demand-side criterion, which calls for an active sub-registry ecosystem that consumes the official registry API.

**Case 3: a user asks the group to name the best of several competing servers.** Neither criterion covers the request. Ranking or choosing between MCP server implementations on behalf of clients or end users is out of scope for the group.

Each of the two adoption criteria has a related work item. "Adoption outreach to popular server maintainers" and "Cataloging specification support by clients and sub-registry products" are both listed as Ideating, with a Q3 2026 target and a champion still TBD.